Diego, a penetration tester, is hired to find the one file on a sandbox host that would let an attacker approve any network rule an agent wants.

In the `openshell-policy` quickstart from Anthropic's claude-quickstarts repository, which runs Claude Managed Agents sessions in NVIDIA OpenShell sandboxes, that file is the OpenShell gateway's client certificate. Whoever holds it can manage every sandbox and approve any rule. Three of the quickstart's services use it: the dispatcher, the reviewer and the audit collector.

It also travels further than those services. With gateway TLS on, OpenShell's Docker driver hands the same certificate to each sandbox's supervisor container. According to the README, the agent's container cannot read that supervisor container, so the certificate is present per sandbox but out of the agent's reach. Diego's report lists all four places where it is found.